**We've got some early traction. What does Anthropic's Founder's Playbook say a founder is actually supposed to accomplish at launch?**

The job at the Launch stage, in the view of Anthropic's Founder's Playbook, is to convert that early traction into a growth engine that is both repeatable and sustainable. Three efforts go into it. You get the product ready for production, you harden the infrastructure that it runs on, and you build an actual company around the product. The playbook doesn't present these as a sequence: the infrastructure hardening and the company building happen simultaneously, and both come on top of making the product production-ready.